**I mostly care about the money side: capital accounts, calls, distributions, statements. I've heard the AngelList plugin for Claude has both a single-item and a list tool for each. True?**

True. The AngelList plugin's listing in the Claude marketplace shows a get form and a list form for each of those four kinds of record:

```
get_capital_account        list_capital_accounts
get_capital_call           list_capital_calls
get_distribution           list_distributions
get_financial_statement    list_financial_statements
```

The naming is consistent: each get tool uses the singular noun, and each list tool uses the plural. These eight tools overlap with what AngelList advertises for fund managers, such as checking capital call status and querying capital accounts and distributions across every vehicle after authenticating once.